List Effective Spend Limits (`GET /v1/organizations/spend_limits/effective`) is a beta Claude API endpoint for Claude Enterprise organizations, and it can fail in two kinds of ways. One is its specific error code, `organization_type_not_supported`, sent with HTTP status 400 in `error.details.error_code`. The other is the set of general HTTP errors, which every method of the Claude API can return. The specific code is therefore not the only failure that a request to this endpoint can produce.